`assess_risk_level(message, unsafe_categories)` is Anthropic's Python example that uses the Claude API to grade a message for content moderation. It accepts the message and the list of unsafe categories. Its prompt has Claude choose one of four levels, based on Claude's confidence that the message should be moderated under those categories. The relevant prompt text is:

```text
Assign a risk level based on your confidence that the user's message should be moderated
based on the defined unsafe categories:

0 - No risk
1 - Low risk
2 - Medium risk
3 - High risk
```